An engineering manager is drawing up next quarter's roadmap for an internal Model Context Protocol (MCP) server. Three tickets sit in the backlog: ask the client which folders to work in, ask the client's model to write summaries, and stream diagnostic messages back to the client.

Each ticket maps to a core MCP feature that SEP-2577, a Final proposal created on 2026-04-14, deprecated. Roots gives a server guidance about which directories or files to operate on. Sampling lets a server request LLM completions from the client. Logging lets a server send structured log messages to clients.

All three still work during the deprecation period, but SEP-2577 signaled implementers to stop building on them. The manager should rescope the tickets: tool parameters or server configuration for directories, a direct LLM provider API for summaries, and stderr (on stdio transports) or OpenTelemetry for diagnostics.